**Q: I've used Claude Code's sandbox for a while, and my understanding is that anything auto-allow approves can bypass the auto mode classifier. Does that still hold?**

Only on versions before Claude Code v2.1.345. On those earlier versions, commands that the auto-allow sandbox mode approves can skip the classifier that reviews Claude's actions in auto mode. In v2.1.345 and later, auto-allow doesn't approve commands in auto mode. The distinction between the two settings explains why the version matters: auto-allow is a Bash sandboxing mode that approves most sandboxed commands for you, and auto mode is a permission mode built around classifier review. Check which version you're running before you combine them.